After a deployment that trims a prompt, running Claude API conversations can suffer one cold cache miss, and on models enforcing the preserved-thinking check their requests are refused until the thinking blocks are dropped. That check binds thinking blocks to the history that produced them, and content moved out of `system` or `tools` alters that history. The fix is to version by conversation: existing sessions continue with their stored `system` and `tools` bytes, while only fresh sessions receive the updated ones.